The Claude Enterprise Analytics API can report different numbers as a result of the session-counting change announced on Nov 20, 2026. According to Anthropic, session counts and message counts can rise or fall, the chat count in user activity can rise, and other counts can change. For each field that changes, Anthropic told readers to check the release note.